Once a Claude Managed Agents tool call has paused for approval, the PHP application replies with two values: a verdict of `'allow'` or `'deny'`, and the paused tool-use event's `$event->id`. The reply travels through `$client->beta->sessions->events->send()` as an entry in `events:`. With PHP SDK 1.0.0+, `ManagedAgentsUserToolConfirmationEventParams::with()` creates it. Here `approve()` is a function that the developer writes.

```php
use Anthropic\Beta\Sessions\Events\ManagedAgentsUserToolConfirmationEventParams;

$confirmation = ManagedAgentsUserToolConfirmationEventParams::with(
    result: approve($event) ? 'allow' : 'deny',
    toolUseID: $event->id,
);
$client->beta->sessions->events->send($session->id, events: [$confirmation]);
```